The BrowserStack plugin for Claude, according to its marketplace listing, handles four kinds of testing work. Users can manage their test cases, execute tests that are either manual or automated, debug failures, and receive suggested fixes. The listing states this as "Manage test cases, execute manual or automated tests, debug failures, and get suggested fixes."